"Approve automatically" is one of two approval modes for Claude Console organization discovery, the feature that lets people join their company's organization when signing up with a business email address. In this mode, people are added to the organization immediately when they ask to join. They can access the workspaces and resources their role permits right away. An Admin selects it under New member approval on the Security page; the other choice is "Require admin approval." Organizations with single sign-on (SSO) enabled can't use organization discovery.